**Anatomy of a Cloud KMS key built for Claude CMEK**

What does a Google Cloud KMS key look like when it is created to serve as a customer-managed encryption key (CMEK) for Claude? It has a handful of properties and one label.

In the Google Cloud console, creation begins on the Key management page, where you open a key ring or make a new one and click **Create key**. After the name come four selections. The purpose is Symmetric encrypt/decrypt, the algorithm is Google symmetric key, the key material is Generated key, and the protection level is HSM.

The label sits further down and is entered before you click **Create**. Click **Additional settings**, then **Add label**, and type `anthropic-org-<ORGANIZATION_UUID>` in **Key 1** and `true` in **Value 1**. The placeholder stands for your Anthropic organization ID. Two formatting rules apply to it: the UUID is lowercase, and the `org_` prefix is left off.

The gcloud CLI creates the key and attaches the label in one command:

```bash
gcloud kms keys create <your-key-name> \
  --project=<your-project-id> \
  --location=<region> \
  --keyring=<your-keyring-name> \
  --purpose=encryption \
  --protection-level=hsm \
  --labels=anthropic-org-<ORGANIZATION_UUID>=true
```

Protection level is where you have a choice. Omitting `--protection-level=hsm` produces a key with software protection, but Anthropic strongly recommends HSM.

A new key is not required. A team with an existing key can use it for Claude CMEK once the organization label has been added to that key. Verification fails unless the key carries the label set to `true`.